Priya runs IT operations at a logistics company and has just been told that she will lead the company's launch of Claude Cowork. Her notes are scattered across a dozen browser tabs, and she wants one starting point that her whole project group can share.

Claude Academy has a page for this job, called "Set up and govern Cowork." It gathers what an organization's rollout team needs in order to set up Cowork, govern it, and roll it out. The page is arranged in three parts. "Plan your rollout" holds the setup checklist. "Train your team" covers champions, enablement programs, Anthropic courses, and AI Fluency behaviors. "Learn more" lists reference material, including Help Center articles and guides on deployment, access controls, monitoring, and security. Priya can send her group to academy.claude.com/products/cowork/setup and work from there.